**Q: I assumed cart was one of the flows in the commerce-agents reference, so I'd add it with `/add-commerce-flow`. Is that right?**

No. In the anthropics/commerce-agents reference, cart, checkout and presentation are not flows. Every agent carries those tools already, and their rules live in the static prompt and the tool descriptions. The layer table showing this is in the commerce-architecture skill of the commerce-builder plugin.

Because there is no cart flow to copy, the `/add-commerce-flow` command treats a request to "add cart" or "add UI" as a different job. It has Claude check the base tools, such as `get_cart`, `add_to_cart` and `checkout` on a shopping agent, and pin their behaviors in eval cases.